Keeping a long Claude thinking phase from timing out on LiteLLM's OpenAI-format routes takes a single change, made in the client, the route, or the proxy. In the client, set a higher timeout. For the route, move from an OpenAI-format path like `/chat/completions`, which drops the Claude API's empty stream events, to LiteLLM's `/v1/messages`. On a LiteLLM proxy, edit the configuration file so that `litellm_settings` contains `sse_keepalive_ping_interval_seconds` set to `15`.